**Claude Code keeps throwing 429s since I pointed it at a specific Google Cloud region. My main model is definitely supported there, so what else could it be?**

Check the second model as well. On a regional endpoint of Google Cloud's Agent Platform (the Google managed Claude service, formerly Vertex AI), both the primary model and the small, fast model need to be supported in your region, so confirming only the primary one isn't enough. Also consider moving to the region `global`, which offers better availability. You can change the region by running `/setup-vertex` in Claude Code, or with `export CLOUD_ML_REGION=global` if you configured it through environment variables.